A graduate student is writing a thesis chapter that compares several ways of dividing money among assets, and then scores each resulting portfolio on risk-adjusted return and on its falls from a peak. He wants one tool in Claude that handles both the allocation step and the scoring step.

The Pyvar Portfolio Analytics plugin in the Claude marketplace covers both. On the allocation side, its functions include three kinds of portfolio optimisation: Markowitz, Black-Litterman (shortened to BL in the plugin's summary line) and risk-parity. On the scoring side, they include Sharpe, Sortino and drawdown measures. All of these belong to the plugin's set of 50 functions, which the `pyvar-portfolio-analytics` skill runs on the live pyvar.com API. Once he adds the plugin to Claude, that one skill is his route to both groups.